**Single-use tokens from message threads**

A fallback credit token (beta) from a request refused in a Claude API message thread is good for one use. To redeem it, the retry either creates a thread or uses no thread. A continue request can't redeem it. The retry sends the whole conversation, together with the `system` and `tools` that are in effect. Failures need care: a timeout, for example, can consume the token with no notice that it did.